One eval health checklist covers both new and existing evaluation suites for Claude API applications. For an eval being written, every item is a construction requirement: the runner, grader and case set should satisfy it by default, not after someone flags a gap. For an eval that already exists, the same items form a verification pass, completed before anything is built on top of that eval.